The profile icon in the bottom left corner, which shows the user's initials, lets a Claude for Education user toggle between accounts. Clicking it allows a switch between the Education account and a previous Free, Pro, or Team account under the same university email. This toggle is available to users who were added to the university's single sign-on (SSO) application.